**Writing my own HTTP wrapper. Which headers does the beta batch cancel call take, and are any mandatory?**

The beta Cancel a Message Batch endpoint of the Claude API, `POST /v1/messages/batches/{message_batch_id}/cancel`, defines three header parameters, and each of them is optional:

- `anthropic-version` is a string, for example `2026-10-21`.
- `anthropic-beta` is an array of AnthropicBeta values.
- `anthropic-workspace-id` is a string.

Credentials are separate from this list. A typical curl call to `api.anthropic.com` also carries `Authorization: Bearer $ANTHROPIC_API_KEY` and `Content-Length: 0`, because the POST has an empty body. In your wrapper, model `anthropic-beta` as a list and the other two as nullable strings.